**Reading the result of an MCP tunnel certificate renewal**

With over 30 days left on the server certificate, a manual renewal for a Claude Enterprise MCP tunnel logs `not yet due for renewal; skipping`. If it does renew, you see `certificate renewal completed successfully`. Both lines apply to Helm and Docker Compose when the setup component is the issuer. To start the renewal on Docker Compose, go to the first host's deployment directory and call the `setup` service's `renew-cert` command:

```bash
docker compose run --rm -T setup renew-cert --output=dir:/data --renew-before=720h
```